**When your machine-creation tool lives in a folder with a space in its name**

A tool installed in a folder such as `Acme Tools` has a space in its path. Claude Desktop handles this from v4.16336.0 onward, the first version that accepts single or double quotes in the `command` field of an `sshHostCommands` entry, the setting that runs a tool to create a remote machine. Wrap the path in single quotes:

```json
"command": "'C:/Acme Tools/acme-dev.exe' create"
```

Quoting applies to the program's path alone. Quoted arguments go in a shebang script on macOS and Linux, or in a `.cmd` or `.bat` file on Windows.